Where will the software for your MCP tunnel run: on one machine or on a Kubernetes cluster? That question selects the deployment method for the tunnel stack on Claude Platform, where MCP tunnels are in research preview. One host points to Docker Compose, and a cluster points to Helm. A team that prefers to supply the tunnel token and certificates by hand (the manual flow) can take either route, and so can a team using programmatic access through Workload Identity Federation.